**If I report a security bug in the Anthropic SDK for Rust, does my name automatically end up in the public write-up?**

It does not happen automatically. The security policy of the Anthropic SDK for Rust, in the anthropics/anthropic-sdk-rust repository, makes recognition depend on the reporter's consent: "With your permission, we will acknowledge your contribution in the security advisory." The security advisory is the notice that Anthropic publishes on GitHub after a fix for the vulnerability is available. If you give permission, your contribution is acknowledged in that advisory, so a reporter who wants credit should say so.